Getting dollar amounts, unit counts and growth percentages written the same way in each Claude report comes down to showing the format in the prompt. A value of `$0.00` stands for money, `0` for a count and `0.0%` for growth, while `...` signals that more elements of the same kind follow.

```text
<top_products>
    <product>
        <name>Product Name</name>
        <revenue>$0.00</revenue>
        <units>0</units>
    </product>
    ...
</top_products>
```

Wrap this block in `<report>` alongside `<summary>`, `<regional_performance>` and `<action_items>`, and the result is an XML skeleton, a template that specifies Claude's output format.